# Design note: why the member's device matters to the Microsoft 365 connector

In Claude for Government, the Microsoft 365 connector runs locally inside Claude Desktop. Each member signs in with their own Microsoft account, and Claude Desktop calls Microsoft Graph straight from that member's machine. Several support cases are easier to place with this arrangement in mind.

**The device's network must reach Microsoft.** A network error during sign-in or during a Microsoft 365 call, with no `AADSTS` code attached, indicates that the device cannot contact the Microsoft Entra or Microsoft Graph host for the tenant's Azure cloud. Allowing outbound HTTPS to those hosts is the remedy.

**The device's identity is checked.** Conditional Access policies apply unchanged. Where a policy demands a compliant or managed device, Entra returns `AADSTS53000` or `AADSTS53003` on Claude's Microsoft 365 calls if sign-in dropped to the browser because brokered sign-in (the operating system's account picker) wasn't available, or if the device fails the policy's grant control. Meet the brokered sign-in requirements for the platform; on Windows, the device must be Entra joined, Entra hybrid joined, or Entra registered. Confirm the device is marked compliant or hybrid joined, as the policy requires, then restart Claude Desktop. A recurring error calls for **Disconnect** followed by **Connect**.

**Editing part of a document starts with a download.** For a PDF or Office file, the connector passes Claude the text alone, no matter which permissions the administrator selected. Claude reads it but can't fill in fields or change a section. The member downloads the file and attaches it in Cowork, or in Chat with **Advanced file analysis** turned on.